**Q: I installed a plugin in Cowork and love its skills. Do I have to install it all over again to use them in Claude Code or in a normal chat?**

No. When you install a plugin in Cowork, it's saved to your account, and because of that its skills and connectors are available in chat and in Claude Code too. Skills are reusable instructions that teach Claude a workflow, and connectors are MCP servers that give Claude access to an external service.

Remember that installing a plugin doesn't add or sign you in to any connector it includes. Open the plugin's **Connectors** tab in Cowork to add or connect each one.